**Q: Why is the morning-plant-pulse skill so picky about the word "updated"?**

Because people at the morning meeting act on it. The skill, part of the Claude for Manufacturing plugin, tells Claude to say the dashboard was "updated" only when the publish call returned a URL in that same run. Its reasoning is that a run saying "updated" without such a URL has told the meeting to trust a page nobody rebuilt. Three other words are ruled out entirely: "shared," "scheduled" and "posted." The dashboard stays private until the user shares it, and the pulse never shares it. A successful run ends with a line such as "Updated **Fairview: Operations Command Center**, `<url>`. Private to you until you share it."